**How to build Send and Stop controls for a Claude Managed Agents session**

A chat interface usually shows a spinner until the server acknowledges an action. In Claude Managed Agents, the natural acknowledgment is the echo: events that your client posts to `POST /v1/sessions/{id}/events` come back on the session's event stream. Two exceptions can leave a spinner turning forever.

**Step 1. Know what is echoed.** Six client event types return on the stream: `user.message`, `user.interrupt`, `user.tool_confirmation`, `user.tool_result`, `user.custom_tool_result` and `user.define_outcome`.

**Step 2. Exempt late confirmations.** If a person approves or denies a tool call that has already closed, that `user.tool_confirmation` is not echoed. An Approve button should not depend on the echo to reset.

**Step 3. Track the budget pause.** When the session reaches its budget cap, it emits `session.status_idle`, and the primary thread emits `session.thread_status_idle`, even when the session has a single agent. Each carries a `stop_reason`. Read it, because an idle session may instead be waiting for a `user.message`, or be blocked on a `user.custom_tool_result` or `user.tool_confirmation`.

**Step 4. Disable Stop during that pause.** A `user.interrupt` sent while the session is paused at its budget does nothing. The server accepts it, ignores it, and it never appears on the stream. A successful send therefore proves nothing in this state, and no echo will follow.

**Step 5. Show the user why work stopped.** Display the latest `session.usage` event, a snapshot of the session's cumulative usage and tracked list cost. If the budget is later removed, a `session.updated` event arrives with `budget: null`, which is the cue to clear the budget from the display.